**State report: tab rules the SDK doesn't enforce**

The state report of Claude's browser SDK toolset (beta; the `_browser_state` method in Python, `browserState` in TypeScript) is subject to rules about tabs that the SDK doesn't fully verify. The SDK never checks that tab IDs are unique, and it doesn't check how many tabs there are. It checks only some of the time that one tab is active. The Claude API enforces these rules and rejects a report that breaks them.